**Where do I look up the settings for the proxy in a Claude Enterprise MCP tunnel?**

*I'm routing a second MCP server through our tunnel with Helm and keep guessing at key names. Is there a proper list somewhere?*

Yes. The Configuration reference page for MCP tunnels in Claude Enterprise documents two things: the tunnel's proxy settings and its chart values. It's at https://platform.claude.com/docs/en/agents-and-tools/mcp-tunnels/claude-enterprise/configuration.

Proxy settings include keys such as `upstream.tls.include_system_cas`, `upstream.tls.ca_file`, and `upstream.allowed_ips`. A dot in those names marks a nested key. With Helm, Argo CD, or `kubectl apply`, you set them under `gateway.config` in your chart values. On Docker Compose they go in `config/mcp-proxy.yaml`. Every route (a name mapped to an internal server URL) shares these settings, so preserve whatever your existing servers depend on when you edit them.